**Worked example: a CONDITIONAL triage result**

A user of the ai-governance-legal plugin (GitHub repository anthropics/claude-for-legal) runs its triage skill:

```
/ai-governance-legal:use-case-triage "Sales team wants to score leads with AI automatically"
```

Suppose the team's practice profile, the plugin's CLAUDE.md file, leads to a CONDITIONAL classification. The attorney-review gate that the skill places before a non-lawyer's APPROVED result is not required for CONDITIONAL outputs, so the result is delivered directly.

The output then lists what is required before proceeding, in a table with the columns Requirement, Owner and Done?. The skill's template offers these entries as examples; the actual required controls come from the practice profile:

| Requirement | Owner | Done? |
|---|---|---|
| AI impact assessment | AI governance counsel | ☐ |
| Privacy review / PIA | Privacy counsel | ☐ |
| Human-in-the-loop requirement — no automated decisions | Product | ☐ |
| Disclosure to affected parties | Product / Legal | ☐ |
| Specific vendor only (the approved vendor's name) | Procurement | ☐ |
| Legal sign-off | GC | ☐ |

Under the table come a governance tier, which is Standard, Elevated or High according to the practice profile, and an approval path stating who has to sign off at that tier.

The skill tells Claude always to close a CONDITIONAL result with this offer: "Want me to start the impact assessment now? I can run the intake questions and produce the assessment document without you needing to run a separate command." On a yes, Claude is to load the `aia-generation` skill in the same conversation and hand over the use case description and the tier already set. On a no, or with no reply, the triage stands as its own output, and the assessment can be started at any time with `/ai-governance-legal:aia-generation [use case]`.